**An absent `email_verified` claim calls for one login**

An absent `email_verified` claim changes how Sign in with Claude (beta) links accounts. If the ID token's `sub`, the per-app user identifier, is new and an existing account has the same email address, the user must log in to that account once to prove that it's theirs. The requirement holds even when the browser is already logged in to it. A login to some other account must not create a link. Never store the `sub` on an account merely because the browser has a logged-in session there.